An admin edits a settings file on a computer to restrict plugin marketplaces, then finds that claude.ai doesn't enforce the restriction. That result is expected, because a file on one machine affects only Claude Code on that machine. To cover claude.ai in a Team or Enterprise organization, an Owner goes to **Organization settings > Claude Code** and, under **Managed settings**, enters the allowlist `strictKnownMarketplaces`, the blocklist `blockedMarketplaces`, or both.